**What a stream listener sees when a Managed Agents session is deleted**

A client reading server-sent events for a Managed Agents session (beta, Claude API) may have its stream end because the session itself was removed. One last event announces this, with its own `id` and the time of deletion as a date-time in `processed_at`. No further events will be emitted for that session, so the client has nothing left to wait for on `GET /v1/sessions/{session_id}/events/stream`. The `type` of this stream-terminating event is `session.deleted`.